**Shared infrastructure behind Claude's connectors**

Claude uses one infrastructure for its connectors (MCP servers that link it to apps and services), whether or not a given connector matches a catalog listing. Someone comparing the two routes therefore isn't choosing between different underlying systems. The two categories that share this infrastructure are custom connectors and directory connectors, the latter being those found in the Connectors Directory.